A municipal transit app turns dispatcher notes into rider alerts. On Claude Sonnet 4.6, the developer measured typical alerts and set the output cap just above the longest one. Can that number be carried over to Claude Sonnet 5?

Two changes make it risky. First, Claude Sonnet 5 runs adaptive thinking by default when the request has no `thinking` field, whereas Claude Sonnet 4.6 ran such requests without thinking. Because `max_tokens` is a hard limit on thinking plus response text, reasoning now draws from the same allowance as the alert.

Second, Claude Sonnet 5 has a new tokenizer that produces approximately 30 percent more tokens for the same text, so an alert of identical wording might be truncated. The exact increase depends on the content and workload shape, so 30 percent is only an approximation. The developer should revisit `max_tokens` with both effects in mind.